**Q: I'm importing chat transcripts from another system into the Claude Messages API. What ordering of roles will it accept in `messages`?**

Check each transcript against three rules.

1. The first message must have the role `user`. A transcript that begins with an `assistant` entry has to be adjusted before you send it.
2. Consecutive messages with the same role are allowed. The API combines them into a single turn, so strict alternation between `user` and `assistant` is not required.
3. Messages with `role: "system"` may appear in the middle of a conversation, but only on models that support this. No beta header is needed for it.

For an import, that means fixing the opening entry where necessary, leaving same-role runs as they are, and confirming model support before keeping system entries mid-conversation.